# Design note: the spawn lease and standby runners

**Context.** Our Claude Code self-hosted environment (a public beta feature of Team and Enterprise plans) uses on-demand runners. The orchestrator runs our `spawn-runner` hook for each spawn request. With `--min-idle` set, some of these are pre-warming requests, which boot a standby runner before any specific session needs it.

**Decision 1: size `--expected-spawn-seconds` from measured p99.** The clock we measure starts when the orchestrator receives the spawn request and stops when the runner registers. It covers time spent waiting for platform capacity as well as boot time, and the flag must be at least the p99 of that span. The value is the server-side lease, and the work order that a runner registers with expires along with it. A workload that takes longer produces a runner that can't register. Every orchestrator replica gets the identical value.

**Decision 2: watch the orchestrator log for pre-warming failures.** A pre-warming request has no session attached, so a non-zero exit from the hook has nothing to mark as failed. The orchestrator records the exit locally only. The server asks for the spawn again once the `--expected-spawn-seconds` lease has expired, which makes that setting the wait before a failed standby is attempted again.

**Decision 3: let unused standbys exit, slowly.** The hook passes standby runners a flag such as:

```bash
--exit-if-unused-min 60
```

A standby that takes no session within that many minutes exits. Because we set `--min-idle`, a replacement is started unless the departing standby was surplus. The value therefore stays well above our boot time.